A request carrying the header value `mcp-tunnels-2026-06-22` is meeting the requirement of the Claude platform's Tunnels API. The value goes in the `anthropic-beta` header, as in this call that lists tunnels:

```
GET /v1/tunnels
anthropic-beta: mcp-tunnels-2026-06-22
```

Developers who build on these endpoints should account for Anthropic's warning about stability. Because the Tunnels API is a research preview, changes may arrive with no deprecation period beforehand.